A consultant has assembled a folder of add-ons for a client and wants to know whether claude.ai would accept the collection before anything is hooked up. One copy is in a public GitHub repository, and a newer draft exists only on her machine.

The Claude API has two endpoints that check whether a plugin marketplace would synchronize into claude.ai, without connecting or storing it:

```
POST /v1/organizations/plugin_marketplaces/validate_repository
POST /v1/organizations/plugin_marketplaces/validate_archive
```

Validate Plugin Marketplace Repository, the first, is for a marketplace held in a public GitHub repository. Validate Plugin Marketplace Archive, the second, is for a marketplace uploaded as a `.zip` of the marketplace directory. She can check the published copy with `validate_repository` and zip the local directory for `validate_archive`. Neither call connects the marketplace or stores it, so both serve purely as checks.